Leftover characters keep showing up in the captions that an agent corrects in a photo archive program: a field meant to lose twelve letters loses one. The developer recently moved to the `computer_toolset_20260801` toolset of Claude's computer use tool, and the keyboard handler silently discards any input field it doesn't recognize.

The discarded field is `repeat`. The toolset's `key` member, which presses a key, accepts an optional `repeat` count from 1 to 100. A handler that ignores it presses the key once, however many presses Claude requested. The handler has to honor the count, as in this Python sketch, where `params` is the call's input and `press` is the application's own function:

```python
def handle_key(params, press):
    for _ in range(params.get("repeat", 1)):
        press()
```

Supporting `repeat` is one of the steps for migrating from `computer_20251124` or `computer_20250124`.